**I sent only `model` in a Claude Tag update and got six keys back. Did the API fill in things I didn't ask for?**

No, that is the normal response shape. The Claude Tag API (in beta, for Claude Enterprise organizations only) has exactly six settings: `enabled`, `instructions`, `model`, `environment_id`, `guest_policy` and `reply_mode`. In a request, every one of them is optional, so a body like this is valid:

```json
{"settings": {"model": "opus"}}
```

A response works differently and always includes all six, however many you sent. The five that you left out of the update are unchanged. Write your parser to expect the full set of keys every time.